An accounting systems administrator has an approved list of mappings and worries that a mistyped account ID or a repeated name will reach the live books.

Step 7 of the `tres-erp-rule-suggestions` skill in the TRES Finance plugin for Claude Code checks for both before anything is applied. Claude follows three steps:

1. It writes the approved ERP rules to `data/<org_name>/rules.json`.
2. It validates inline by cross-referencing every account UUID in `rules.json` against `chart_of_accounts.txt`, the chart of accounts fetched earlier, flagging any UUID not found, and it checks for duplicate rule names.
3. Only after the user confirms, it applies each rule through the tres-finance MCP server with the `upsertRule` mutation:

```graphql
mutation { upsertRule(rule: $ruleInput) { status } }
```

The administrator sees any flagged UUIDs before giving the confirmation that starts the rule calls.